**Where to set `teammateMode` in Claude Code**

`teammateMode`, which chooses whether Claude Code shows agent team teammates in your main terminal pane or in split panes, can go in any settings file: user, project, local, or managed. Claude Code also reads a value that older versions left in `~/.claude.json`. For one session, the `--teammate-mode` flag takes precedence over the key.

```json
{
  "teammateMode": "auto"
}
```